Ranking ways to cut the Claude API bill for a crossword-hint generator, a developer wants a savings percentage beside each idea: prompt caching, batch processing, shorter outputs. Anthropic's Cost Optimization page, which publishes current measured expectations for such levers, won't load today. He half-remembers some percentages from an earlier visit.

Those recollections stay out of the plan, because per-model figures change with each model release. Without the current page, each lever's expected effect is written as a relative bucket with no figure attached. He sorts his ideas into groups such as large, medium and small, judging by the shape of his own workload, and states in the report that the fetch failed.

Should the app's owner insist on a number when nothing current is available, one may appear, marked "unverified - from memory" each time it is used.